**When a gateway test fails on every run**

Some MCP servers and gateways list their tools only for requests that carry a vault credential, a secret kept in a Claude Managed Agents vault. On a self-hosted deployment, the way to test such a receiver is to run an agent session against it. The command-line test can't succeed there, whichever header it targets: `cma-server check-gateway` sends agent identity tokens but no vault credential, so it always fails when tool listing depends on that credential.